Two things are to stay out of commit messages in the Anthropic DevRel team's Claude Code playground: attribution trailers, meaning lines added to a commit message to give credit, and model identifiers. The rule applies to commits in that particular repository. Claude finds it among the working instructions in the `CLAUDE.md` file of anthropics/claude-code-playground, which Anthropic hosts on GitHub.